Every weekly Zoom call at a small accounting practice is held in English, yet the live text that their developer's app receives takes a noticeable while to settle at the start.

The Zoom RTMS troubleshooting guide in the partner-built Zoom Plugin for Claude (anthropics/knowledge-work-plugins) attributes a startup delay before transcription stabilizes to Language Identification (LID). With LID enabled, RTMS is auto-detecting and auto-switching languages. When a fixed language is wanted, the solution is to set a source language and disable LID:

```javascript
transcript: {
  content_type: 5,
  src_language: 9,   // English
  enable_lid: false  // Fixed language, no auto-switch
}
```

`src_language: 9` selects English, and `enable_lid: false` turns off the automatic switching. The advice is conditional on wanting one fixed language, as this practice does for its English-only calls.